The maker of a game-design assistant sees three complaints in the bug tracker. World bibles come out larger than one request can hold. Some generations need longer than a request is allowed to run. And a tool call that saves a big level file occasionally stops before it is complete.

These three symptoms match the cases that Resumable Messages, a beta feature of the Claude API, is meant for:

- a turn needs more output than one request allows
- a turn needs more time than one request allows
- long responses stop in the middle of a sentence or a tool call

With the feature on, the API can pause the turn and return a resumption token, and a later request continues from the stopping point. The developer enables it with the `resumption-2026-10-08` beta header and `"resumption": {"type": "enabled"}`.